The "Virtual Agent Campaign Web and Mobile Wrapper" flow in the Zoom plugin, a partner-built Claude plugin in anthropics/knowledge-work-plugins, names three situations where it applies. The first is a team that already runs a campaign-based web embed and needs consistent mobile behavior. The second is a team that needs native app callbacks for exit or support handoff while keeping its web bot logic. The third is a team that wants to avoid rebuilding the bot UI natively on each platform.